**Briefing for UKG customer administrators: UKG Bryte**

**What it is.** UKG Bryte is a plugin that appears in the Claude marketplace at https://claude.com/marketplace/plugins/ukg-bryte-connector. It connects Claude with the HR (human resources) and workforce data that an organization holds in UKG.

**What it is for.** The listing names three uses. People can find colleagues and org charts, they can check time-off balances, and they can request and track time off.

**Release stage.** UKG Bryte is in Beta Early Access, the name the listing gives to its current stage of availability.

**Who applies.** Access comes by application, and the people named as able to apply are UKG customer administrators. In the listing's words, "UKG Bryte is in Beta Early Access: UKG customer administrators can apply for access."

**Tools.** Three tools come with the plugin. They are named `run_read_tool`, `run_write_tool` and `search_tool`.

**Sign-in.** Each person uses UKG Bryte through their own UKG sign-in, and what that person can see through Claude is limited to what their UKG permissions allow. An administrator weighing an application can take the existing UKG permissions as the boundary on what each user will see.